Quinbook, the Claude marketplace plugin that exposes the quinbook API as an MCP server, handles login through OAuth. Users sign in with their own quinbook credentials. The plugin is also multi-tenant, meaning it can work with more than one company, and it provides this through `me_switch_company`.